Survivors of sexual violence and their loved ones can get free, confidential crisis intervention and support 24/7 from trauma-informed support specialists who staff the National Sexual Assault Hotline. The organization behind that hotline, and behind related online services, is the Rape, Abuse & Incest National Network, known as RAINN, which has been linking survivors to confidential help for more than 30 years.